In a pilot at a fintech startup, three developers get all the company's settings, one gets only some, and one gets none. Marcus, who runs the pilot, suspects that their installs are of different ages.

Version is a prerequisite when a Claude Desktop third-party (3P) organization manages Claude Code from the Enterprise Admin Console. Developers need Claude Code 2.1.336 or later, along with the same version of the VS Code extension. Earlier versions either ignore the console or follow only part of it, which matches what Marcus sees. He should check both the terminal install and the extension on each pilot computer.

Some organizations need more than 2.1.336. In-app Google, Workforce Identity, and Entra ID sign-in require a later version of Claude Code. If Marcus's company uses one of these, he should prepare in-app sign-in before the developers update.